**Q: Am I right that the initiating-coverage model isn't supposed to have numbers typed straight into formulas, apart from things like 12 months in a year?**

Yes, that is the rule. The formatting standards for Task 2 (Financial Modeling) of the initiating-coverage skill, from the equity-research plugin in Anthropic's anthropics/financial-services repository, allow no hardcoded numbers in formulas except constants like 12 months. The same standards cover how the Excel workbook is laid out and labeled. They call for professional borders and shading, clear section headers, grouped rows so that parts of a sheet can be collapsed, named ranges for key inputs and outputs, and clear units such as $ thousands or $ millions.